Speeding up repetitive workflows in drafting, research, diligence and matter management is the kind of productivity gain that, according to Anthropic, the legal industry has historically been quick to take up from new technology. Anthropic's guide "Claude for the legal industry" says the current example is systems that act on the work instead of only answering questions about it, which it calls agentic AI.